**Q: So here's what I'm curious about. Sometimes I don't want a file, I just want to know who owns something, or when it happened, or whatever we know about a topic. What does Anthropic's enterprise-search plugin do with those?**

Its search-strategy skill, found in the anthropics/knowledge-work-plugins repository, has a query type for each of those cases.

"Who's working on X?" is a Person query, which searches task assignments, message authors and document collaborators. "When did X happen?" is a Temporal query, which searches with a broad date range and looks for timestamps. "What do we know about X?" is an Exploratory query, which searches broadly across all sources and synthesizes the results.